The Messages API doubles as a test bench for the Message Batches API. Before submitting a batch, send one request of the same shape through the Messages API as a dry run, which helps avoid validation errors in the batch. Pair that with a model check: every request in the Message Batch has to use a model that the Message Batches API supports.

```text
1. Dry run one request shape with the Messages API.
2. Confirm that all requests use supported models.
3. Submit the batch.
```